**`demo-app/` in sentry-autofix**

`demo-app/` is a directory in the sentry-autofix quickstart, the Claude Managed Agents example in anthropics/claude-quickstarts that turns Sentry errors into pull requests. It holds a small Express checkout service with a real bug: any cart without a coupon code returns a 500. The service is there as a sample on which to try the fix workflow.